While tidying a draft for her professor, a consumer protection clinic student finds a bracketed note in the middle of a paragraph and thinks about removing it so the page looks finished. The note has the form `[UNCERTAIN: ...]`, which the legal-clinic plugin in Anthropic's claude-for-legal repository uses to say that it is uncertain about a point. The plugin's `/ramp` onboarding skill tells students how to treat it: the flag is a prompt to research the point or ask the professor, not to delete the flag and move on. Removing it would hide the open question without answering it. The student has two proper routes, which are doing the research herself or taking the question to the supervising professor.